Eight fields make up the example `deployment_run` object below, which Claude Managed Agents (beta) creates when a scheduled deployment attempts a trigger: `type`, `id`, `deployment_id`, `trigger_context`, `session_id`, `error`, `agent` and `created_at`. The `agent` entry carries both an `id` and a `version`. This run failed, so its `session_id` is null.

```json
{
  "type": "deployment_run",
  "id": "drun_01abc124",
  "deployment_id": "depl_01xyz",
  "trigger_context": { "type": "schedule", "scheduled_at": "2026-05-09T00:00:00Z" },
  "session_id": null,
  "error": {
    "type": "environment_archived_error",
    "message": "environment `env_01abc` is archived"
  },
  "agent": { "type": "agent", "id": "agent_01ghi789", "version": 3 },
  "created_at": "2026-05-09T00:00:01Z"
}
```